A 405 when testing a Claude Managed Agents deployment by hand means curl sent a GET, its default without a body. Sending `-X POST` with `-d '{}'` fixes it, and a session is created right away. Three endpoints cover testing a deployment, reviewing its past runs and controlling it:

```
POST /v1/deployments/$DEPLOYMENT_ID/run?beta=true
GET  /v1/deployment_runs?deployment_id=...&has_error=true
POST /v1/deployments/$DEPLOYMENT_ID/{pause|unpause|archive}?beta=true
```

The first line is the manual run, the second is the runs history, and the third pauses, unpauses or archives.